Empty thinking text in a Claude API stream is the default behavior on Opus 4.7+, Sonnet 5+, Fable 5/5.1/5.2 and Mythos 5/5.1/5.2, because these models omit thinking display unless the request asks for it. A TypeScript developer who wants summaries of the model's thinking opts in by adding `display: "summarized"` to the adaptive configuration:

```typescript
thinking: { type: "adaptive", display: "summarized" }
```